**I'm trimming my system prompt and tool list. How do I see whether each edit actually made the request smaller?**

Use the token counter in Anthropic's Python SDK for the Claude API. Pass `client.messages.count_tokens` the same model, system prompt, tools and messages that you would send, then read `.input_tokens`. Repeat after every trimming step and subtract.

```python
import anthropic

client = anthropic.Anthropic()

# MODEL, SYSTEM_PROMPT, SYSTEM_LEAN and TOOLS are your own values
messages = [{"role": "user", "content": "Claim CLM-001: rear bumper damage"}]

before = client.messages.count_tokens(
    model=MODEL, system=SYSTEM_PROMPT, tools=TOOLS, messages=messages
)
after = client.messages.count_tokens(
    model=MODEL, system=SYSTEM_LEAN, tools=TOOLS, messages=messages
)
print(before.input_tokens - after.input_tokens, "tokens saved")
```

One exception applies: `count_tokens` rejects server tools such as the tool search tool, so those requests need a different measurement.